# The KMS key behind an EFS customer-owned S3 bucket

An Amazon S3 bucket used as customer-owned storage for Enterprise Frontier Safeguards (EFS, currently in beta) depends on its AWS KMS key for both directions of traffic. When the key is disabled or scheduled for deletion, writes to the bucket and reads from it begin to fail, and they keep failing until someone restores the key. The rule is therefore tied to the bucket's whole life: as long as the bucket exists, its key stays enabled and unscheduled for deletion.

That life includes the **Draining** status, which a bucket shows once no workspace uses it but one did earlier. A draining bucket keeps its KMS key along with its versioning, lifecycle rules and IAM roles. Waiting doesn't end **Draining**. Deleting the storage destination ends it, and so does selecting the bucket for a workspace again. Anyone unable to delete the destination should speak with their Anthropic account team before taking away Anthropic's access.

Two kinds of key damage have different repairs. A key that was only disabled is enabled again. A key whose deletion was scheduled takes two actions: cancel the deletion before the waiting period chosen for it (7 to 30 days) runs out, then enable the key, since AWS leaves it disabled after the cancellation. If the waiting period passes, AWS KMS deletes the key, and nobody can read the data it encrypted.

The waiting period is not the time available for a fix. While Anthropic can't write Sealed Safety Data to the bucket, it retries for a limited time only and doesn't divert the data to Anthropic-managed storage. Workspace requests get a grace period of up to 24 hours, after which Anthropic might refuse them.